The value `max_iterations_reached`, when it appears as the `result` of a `span.outcome_evaluation_end` event in Claude Managed Agents (beta), means grading for that outcome is over. The grader, which scores the agent's work against the rubric, runs no further evaluation. The session does not go idle at once, though. One final acknowledgment turn follows, and only after it does the session transition to `idle`.